Claude Approvals, a GitHub pull request check that reports who still has to approve, has several setup prerequisites. The Claude organization has to qualify for the feature and hold usage credits, which pay for the model runs that a policy starts. The Claude GitHub App must be installed on the repository and linked to that Claude organization. The person doing the setup also needs permission to merge into the repository's default branch.